**Questions about the "session" in Claude Code's diff pane**

Much of the built-in `diff` mod, which provides `/diff`, depends on when and where a session began.

*What does the pane compare by default?*
It compares the working tree against HEAD, split at the session's start. The engine supplies that start through `$.session.usage()`.

*Does resuming move the start?*
No. A resumed session keeps its first start, while `/clear` begins anew.

*Can the split be avoided?*
Two other bases exist: plain HEAD and the merge-base with the default branch. When either is active, the base line under the header names it. The plugin's store remembers the choice for each repository.

*Does the pane come back by itself after a resume?*
A resumed or continued session whose transcript already holds an edit of the kind that opens the pane, a successful main-loop edit, opens it on the usual automatic terms once the terminal width is known. One case differs from the built-in panel. The built-in opens on the history it restores even if the tree lists nothing, and the mod leaves that case to the next edit or shell command that lands.

*Which repositories count as the session's?*
The one it started in counts, and so do those of folders added through `/add-dir` or `--add-dir`, although a folder the session can already reach is not treated as added. A session started in no repository also takes those below its folder where Claude edited files, then any right inside it, except when the folder is the person's home folder.

*How are several repositories shown?*
Each has a tab, and a menu replaces the tabs when there are too many. Clicking switches between them, as do the left and right arrows while the pane holds the keyboard.